Jonas builds internal tools for a game studio. His admin dashboard has a button that shuts off a credential for good, and he wants the confirmation screen to show details of what was just shut off. He had planned to stash those details beforehand in a temporary table.

The response already carries them. A successful call (HTTP 200) to the Claude API's Revoke API Key endpoint, `POST /v1/organizations/api_keys/{api_key_id}/revoke`, returns an `APIKey` object. The example response contains `id`, `created_at`, `created_by`, `expires_at`, `key_type`, `name`, `partial_key_hint`, `principal`, `scope`, `status` and `type`, where `type` has the value `"api_key"`.

For his screen, Jonas picks `name` (in the example, `"Developer Key"`) and `partial_key_hint` (`"sk-ant-api03-R2D...igAA"`). He puts a warning ahead of the button as well, because revoking can't be undone.